**Use secret references from your self-hosted agent proxy** is a checkbox on the Claude Tag custom connector form. It lets a credential point to an entry in the proxy's secrets file. The form shows it when someone adds a credential to a bundle or replaces a bundle credential's secret. Two conditions apply: the person has permission to manage the whole organization, and one of the organization's self-hosted environments has an Agent Proxy key that isn't revoked or expired.